Claude Opus 4 is retired except on Claude Models on Google Cloud (Google managed). Claude Opus 4.1 is also retired, with two exceptions: Claude Models on Google Cloud (Google managed) and Bedrock. Both models keep a listed price for the Message Batches API, Claude's asynchronous bulk processing feature, and the figures are identical: $7.50 / MTok for batch input and $37.50 / MTok for batch output, with MTok meaning one million tokens.